**Q: My understanding is that in claude-for-manufacturing the dashboard only reads pulse day records and never fills in fields afterwards. Have I got that right?**

Yes. The pulse day record contract in the claude-for-manufacturing plugin puts all the writing on the producer, which is step 3 of the `morning-plant-pulse` skill. The producer writes every field at emit time, and it takes the values from the report it has just computed.

Readers of the record, such as the Operations Command Center dashboard's trend panel or a later pulse run drawing the trend, do not add to it. The contract states it this way: "Nothing on this record is added later by a reader."